# How to fetch daily activity summaries with curl

This procedure retrieves organization-wide activity from the Claude API's beta Get Activity Summaries endpoint.

**1. Check access.** The organization must be on a Claude Enterprise plan, and the API key must have the `read:analytics` scope.

**2. Pick the first day.** `starting_date` is the one required query parameter. Write it as a UTC date in YYYY-MM-DD format. That day is included in the results, and it cannot be earlier than 2026-01-01.

**3. Decide whether to set an end.** `ending_date` uses the same UTC format but is optional and exclusive, so the day it names is not returned. The latest value it can take is today. If you leave it out, it becomes the most recent available day + 1, and the final entry then covers the most recent day that has data.

**4. Send the request.**

```bash
curl -G https://api.anthropic.com/v1/organizations/analytics/summaries \
    -H 'anthropic-version: 2026-10-21' \
    -H "Authorization: Bearer $ANTHROPIC_API_KEY" \
    -d 'starting_date=2026-09-01'
```

This call has no `ending_date`, so it returns 2026-09-01 through the latest available day. To get September 2026 alone, add `-d 'ending_date=2026-10-01'`. The `anthropic-version` header is optional on this endpoint.

**5. Read the response.** It arrives in the `data` / `next_page` envelope shared with the other analytics list endpoints. The daily entries are in `data`. At present the whole series comes back in one page, so `next_page` is always null, and there is never a cursor to pass in the optional `page` parameter. One request is enough.